A people-analytics specialist at a retail chain prepares the quarterly hiring summary for her leadership. She wants to know whether the recruiting add-on for Claude offers anything for data fields and reports, or only for looking up conversations. The Metaview plugin for Claude, from the company that calls itself "The AI platform for recruiting," lists tools for both among its 16. Three are field tools:

```
list_fields
list_field_values
create_ai_field
```

Two are report tools:

```
create_report
search_reports
```

Each group contains one tool whose name begins with `create`, next to tools named for listing or searching. These five appear under "Tools" on Metaview's Claude marketplace page, which also says that users can search, analyze and extract insights from their recruiting data.